**Q: I want Claude to size its own reasoning, so I was going to set effort to `adaptive`. Is that how it's done?**

No, `adaptive` belongs to a different setting. On the Claude API it is a thinking type, not an effort level. Thinking is the work that Claude does before it answers, and with adaptive thinking Claude determines for each request whether to think. Effort has a wider reach: it sets how many tokens Claude spends on the whole response, and that includes how often and how deeply it thinks. The two interact but take separate values. `high` is an example of an effort level, while `adaptive` is chosen as the type of thinking.